A technology lead has a spreadsheet of her firm's vendors and wants to tick off the ones Claude can reach before she proposes a pilot.

The README of Anthropic's Claude for Financial Advisors plugin lists 23 connectors, which are third-party links that bring a vendor's data or tools into Claude: 55ip, Addepar, BlackRock, Black Diamond, CAIS, Capital Group, Conquest Planning, Envestnet Tamarac, FINNY, Flourish Financial, Franklin Templeton, iCapital, Invesco, Jump, MoneyGuide, MSCI, Nevis, Orion Advisor Solutions, Schwab, Vanguard, Wealthbox, Wealth.com and Zocks.

A vendor missing from those 23 may still be reachable. They join other connectors already available in Claude, including Microsoft 365, Salesforce, Box, FactSet, S&P Global and Morningstar. For a system that isn't connected, the plugin's skills fall back to paste or upload.